A legal-drafting tool shows "Something went wrong" for every failed call to its agent. In testing, three different mistakes triggered it: a required field left out, a mistyped session ID, and an enormous pasted document.

Claude Managed Agents endpoints (beta, header `managed-agents-2026-04-01`) tell these apart by HTTP status and by the `error.type` field inside the JSON error body:

| Status | `error.type` | Meaning |
|---|---|---|
| 400 | `invalid_request_error` | The request was malformed or missing required parameters |
| 404 | `not_found_error` | The requested resource doesn't exist |
| 413 | `request_too_large` | The request body exceeds the maximum allowed size |

The missing field matches 400, so the developer corrects the request. The mistyped ID matches 404, which calls for checking the ID. A document that pushes the body past the size limit matches 413, and the app can ask the user for something smaller.